**Reusing a custom summary prompt on message threads**

*Q: Our regular Claude Messages API calls use the `compact_20260112` edit with our own `instructions` for the summary. Can the same object go on a message thread, on any cloud?*

No on both counts. On a message thread, threshold compaction (beta) is accepted in a single form: `pause_after_compaction` must be `true`, and `instructions` must be absent. Choosing your own `trigger` is fine. Anything else, including your current object, gets a 400 error.

```json
{
  "type": "compact_20260112",
  "trigger": { "type": "input_tokens", "value": 100000 },
  "pause_after_compaction": true
}
```

The platforms that offer this form on threads are the Claude API, Claude Platform on AWS, and Claude in Microsoft Foundry. Send the `message-threads-2026-08-12` and `compact-2026-01-12` beta headers with it.